**`resource_details` with its three fixed keys**

`resource_details`, when an Access Transparency event from the Activity Feed carries it, becomes an object with exactly `type`, `id`, and `parent` in the event's leaf, its entry in the beta transparency log. `parent` is always `null`, and the key is written even if the served object lacks it:

```text
served: {"type": "message", "id": "msg_01HXAMPLE12345678"}
leaf:   {"id":"msg_01HXAMPLE12345678","parent":null,"type":"message"}
```

The other nested field, `actor`, follows the same pattern in this Claude Compliance API feature. A carried `actor` has exactly `type` and `email_address`, and `email_address` is always `null`.